A hotel group's concierge chatbot uses Claude on Microsoft Foundry, and a developer is preparing a CI job that should send Anthropic CLI (`ant`) commands there as well. He needs to know which setting actually points the tool at Foundry.

With `ant` 2.6.0 or later, any of three things selects Microsoft Foundry: the `ANTHROPIC_FOUNDRY_API_KEY` environment variable, the `ANTHROPIC_FOUNDRY_AUTH_TOKEN` environment variable, or the `--foundry-resource` flag. The similarly named variable `ANTHROPIC_FOUNDRY_RESOURCE` does not select Foundry when it is set alone, so a job that exports only that one will not be routed there.

Credential resolution in `ant` is first match wins, and Foundry sits after sources such as `ANTHROPIC_API_KEY`, `ANTHROPIC_AUTH_TOKEN`, a named profile and Workload Identity Federation variables. He confirms the runner's `ant` version, sets one of the three selectors, and makes sure no earlier source is present in the job.